**Two of our services will share the Spend Limits API, one reading limits and one handling approvals. Separate quotas?**

No, they draw from the same allowance. The Spend Limits API permits 60 requests per minute per Claude Enterprise organization, counted across all eight endpoints together. The spend limit endpoints and the increase request endpoints have no individual budgets.

Suppose your reader sends 45 requests in a minute and the approval service sends 20. The total of 65 is over the limit even though neither service reached 60 alone. Requests beyond the limit return 429 Too Many Requests, so pace the two services against their combined rate.